**With Windsor.ai for Paid Media, I believe one command reports on campaigns from all my connected accounts rather than a single platform. Have I got that right?**

You have. In Windsor.ai for Paid Media, the plugin that Windsor.ai makes for the Claude marketplace, the command is:

```
/campaign-report
```

It produces a campaign performance report across every connected ad account. The platforms it spans are Google Ads, Meta Ads, TikTok Ads, LinkedIn Ads, Microsoft Ads, Amazon Ads and ChatGPT Ads. The scope is set by which accounts are connected: each one is part of the report.